# One request, four languages: the shape of a first Claude API program

A first program against the Claude API follows the same three moves whether it is written with Anthropic's Python, TypeScript, C# or Go SDK. It creates a client. It sends a single request to the Messages API, the endpoint that takes conversation messages and returns Claude's reply. Finally, it walks through the response's content blocks and prints only those that hold text.

The quickstart request carries three values: the model (`claude-opus-5-6`), a max tokens value of 1000, and a messages list with one user message in it.

The client constructor takes no arguments in any of the four languages: `anthropic.Anthropic()` in Python, `new Anthropic()` in TypeScript, `new AnthropicClient()` in C#, and `anthropic.NewClient()` in Go. A key never appears in the program, because the SDK picks up the `ANTHROPIC_API_KEY` environment variable on its own. If that variable is unset, it uses the credentials from a sign-in with `ant auth login`, a command of the `ant` CLI.

Python shows the pattern compactly. After `pip install anthropic`, this goes in `quickstart.py`:

```python
import anthropic

client = anthropic.Anthropic()

message = client.messages.create(
    model="claude-opus-5-6",
    max_tokens=1000,
    messages=[{"role": "user", "content": "Explain what a tide pool is."}],
)

for block in message.content:
    if block.type == "text":
        print(block.text)
```

Running `python quickstart.py` prints the answer. Notice that `message.content` is a list of blocks rather than a string, which is why the final loop tests each block's `type` before reading its `text`.